Teams looking to standardize how Claude works across their organization are one of four audiences that Anthropic lists for its guide to skills, the feature for teaching Claude a workflow once. Power users automating repeatable tasks are another. The remaining two are MCP connector builders adding workflow knowledge to their integrations and developers who want Claude to follow specific workflows consistently. The document aimed at these readers, dated January 29, 2026, is "A complete guide to building skills for Claude."